Claude for Financial Services is the collection published in Anthropic's GitHub repository `anthropics/financial-services`. It provides three kinds of material: reference agents, skills and data connectors. According to its README, these target the financial-services workflows that Anthropic sees most, which it lists as investment banking, equity research, private equity and wealth management.